**Before I open a support ticket about the missing Compliance API toggle in Claude Console, what should I rule out myself?**

Two things, assuming your Claude Console organization is on the Claude API and the **Compliance** page either shows a page-not-found error or has no **Compliance API** section. First, confirm that you have the admin role. Second, confirm that your organization has no parent organization.

When both check out, your organization might not be eligible for self-service enablement. Self-service access is offered to Claude Enterprise organizations and to eligible standalone Claude Console organizations, so being standalone doesn't guarantee it. At that point the ticket is justified: contact your account team or Anthropic support at `support.claude.com`.